**Fix the shape or shrink the body?**

A rejected request to the beta Claude Managed Agents API may be badly formed, or it may be too big, and the response says which. Malformed input and absent required parameters both lead to status 400, whose error type is `invalid_request_error`. A body that goes over the maximum allowed size leads to status 413 instead, and that failure is labeled `request_too_large`.